A role on Claude Platform on AWS that cannot create or enumerate workspaces, even though its IAM policy appears to allow those operations, may have a workspace ARN in the `Resource` field. Creating and listing workspaces are account-scoped operations, and a workspace ARN does nothing for them. Even `aws-external-anthropic:*` scoped to one workspace silently filters them out. Setting `"Resource": "*"` on the Allow statement is how they are granted. The two actions concerned are `aws-external-anthropic:ListWorkspaces` and `aws-external-anthropic:CreateWorkspace`.